The web fetch tool (`web_fetch`) received two additions in consecutive releases of the Anthropic Go SDK. Version 1.72.0, dated 2026-09-10, added `content_too_large` as one of the tool's error codes. Version 1.73.0, which followed on 2026-09-15, added `url_sources` to the web fetch tool.